**Q: My understanding is that price-to-book is the equity multiple for companies that lose money. Is that what Anthropic's initiating-coverage skill teaches?**

No. In the valuation reference of the initiating-coverage skill (equity-research plugin, anthropics/financial-services repository), the equity value multiple for unprofitable companies is P/S, or Price/Sales. P/B, or Price/Book, is described as good for financial institutions.

The third equity value multiple for trading comps is P/E, or Price/Earnings, which the reference calls the most widely used. P/E fits profitable companies with a stable capital structure, and consumer and retail companies are the examples given.